Tests for a karaoke app's song-intro writer run against a fake server that imitates Claude. The developer built the fake for Amazon Bedrock `bedrock-mantle` and now wants it to stand in for the other AWS routes too. Changing the hostname isn't enough, since each offering exposes a different API surface.

- **Claude Platform on AWS** serves the Claude API itself, with paths of the form `/v1/{endpoint}`.
- **Amazon Bedrock `bedrock-mantle`** serves the Messages API at `/anthropic/v1/messages`.
- **Amazon Bedrock `bedrock-runtime`** serves Bedrock's Converse and InvokeModel operations.

So the existing fake, which listens on `/anthropic/v1/messages`, matches only `bedrock-mantle`. To imitate Claude Platform on AWS, it has to answer on `/v1/{endpoint}` paths with no `/anthropic` prefix. Imitating `bedrock-runtime` means modeling Converse or InvokeModel, which are Bedrock's own interfaces.